A webhook handler that builds its own worker for self-hosted Claude Managed Agents sessions (beta) can set the memory sync interval and the deletion behavior right there, like any other code that constructs one. Both are options of the SDK's `EnvironmentWorker`, named `memory_sync_interval` and `memory_sync_deletions` in Python. One kind of worker is fixed at the defaults of 15 seconds and `"enabled"` deletions: the `ant` CLI worker.